**The Share cloud sessions setting**

**Share cloud sessions** is a setting at Organization settings > Data and privacy that controls session sharing for Claude Code cloud sessions. In a Claude Enterprise organization with the unified HIPAA configuration applied, sharing is off until an Owner turns this setting on. It is separate from the **Cloud sessions** toggle, so developers can have working cloud sessions and still be unable to share them.